If Claude omits a file that a connector's tool returned, or swaps the whole result for an error, a duplicated link may be the cause. That can happen when another part of the result, such as the text in `content`, repeats the download URL, the URL's query string, a long value from that query string, a path token, or the value of a header. A second signed link to your storage isn't allowed in the result. With the experimental MCP files extension, the address belongs only in the target's `url`.